**Stale content or bulky content: picking the right tool**

When an agent's history on the Claude API grows expensive, ask whether the excess material still matters. If it has gone stale, like a large ledger the agent finished reading several turns ago, it can simply be removed, and the feature for that is context editing. If the material remains relevant but takes too many tokens word for word, the conversation as a whole needs shrinking into a compressed form, and that feature is compaction. Both are accessed through beta requests.